A routing can fail to fit a quote in ways that the claude-for-manufacturing consolidated dataset records explicitly. If its part is missing from the item master, that is mismatch class 1, stored as `no_matching_part`. If it was written for a revision different from the quoted or current one, that is class 4, stored as `revision_mismatch`, and nothing fixes it automatically. Both values go in `routing_mismatch`, which is otherwise null. A routing with no revision at all is labelled revision-unknown, with no assumption that it matches the drawing; this is how the `routings` tab treats a null `part_revision`.